**Q: We have a parent organization with several linked ones. How do I list the plugin marketplaces of one child organization in Terraform?**

Use the `organization_id` argument of the `anthropic_beta_plugin_marketplaces` data source in the Anthropic Terraform provider. It works this way for a `read:org_audit` or `read:compliance_org_data` key that was created for all of a parent organization's linked organizations. With such a key, `organization_id` names a child of that parent to read instead of the organization the key was created in.

Give the value as the organization's UUID or as its `org_`-prefixed ID. A value in neither form returns a 400. You get a 404 if the organization is not a child of the key's parent, or if the Plugins API is not available there.